Tracked changes is a feature of Claude Data, the Anthropic product that was called Claude Dashboards before it became generally available. It shows who edited what, and that record lets a user go back to an earlier version. Anthropic's Claude changelog listed tracked changes among the features added in the general availability release, alongside data stories, certified queries, live sharing, design systems, and caching.